Asking for an outcome is enough to set a repository skill in motion in the Claude Managed Agents beta. Take the request "Do a notebook audit of managed_agents/CMA_iterate_fix_failing_tests.ipynb against the cookbook style guide, and give me the score." It mentions no skill, yet an agent on `claude-sonnet-5-5` with the `anthropics/claude-cookbooks` GitHub repository mounted in an Anthropic-hosted (`anthropic_cloud`) environment uses `cookbook-audit`. The model compares the intent of the request with the skills found under `.claude/skills/`, and the text that it compares against is each skill's `description`.